**Destinations for Claude API spans**

A destination is your observability backend's OTLP (OpenTelemetry Protocol) HTTPS endpoint plus its auth header, registered once in the Console. The Claude API delivers its server-side OpenTelemetry spans straight to that endpoint, and those spans never pass through your process. Registering a destination requires the admin role in your Anthropic organization. Claude SDK spans travel differently: they reach you through your own OTel exporter. API spans are available on the Claude API only, and this tracing was in beta as of October 13, 2026.